**Questions and Answers on the Pixeltable Plugin's Guidance**

*What subjects does the Pixeltable plugin advise on?*
The plugin, which helps with multimodal AI applications, gives guidance on tables, computed columns, embedding indexes, user-defined functions (UDFs), tool-calling agents, and AI provider integrations. Computed columns are columns whose values the system calculates.

*How does a user ask for that guidance?*
A plain-language request is enough to get help from the plugin's built-in agents. The plugin's listing suggests "set up a video search table with embedding indexes" as one such request. It also gives "design a RAG pipeline for PDF documents", where RAG stands for retrieval-augmented generation, and "debug why my computed column returns empty results".

*Which agents are built in?*
There are two specialists, a Pipeline Architect and a Debugger. The listing states that each of them encodes best practices and anti-patterns specific to Pixeltable, so that users avoid common pitfalls.

*What does Pixeltable take the place of?*
By the listing's account, it stands in for a combination of LangChain, pandas, and vector databases that a developer would otherwise stitch together. The user works instead in one unified system.

*What happens when a row is inserted?*
The listing says that the insertion automatically triggers the whole computed-column pipeline in that unified system.